**`https://auth.claude.com` in a Content Security Policy**

`https://auth.claude.com` is the host that an app's route redirects to after a user submits a form-based Claude button in Claude Platform OAuth, a beta service. A form-based button is a `<button type="submit" class="claude-button">` inside a form whose action is the app's sign-in or Linked billing route. Because of that redirect, a site whose Content Security Policy includes a `form-action` directive adds `https://auth.claude.com` to it. The step applies when both conditions hold: the button submits a form, and the policy has that directive.